Every morning a front-end developer at a travel site finds yesterday's change stuck: one automated test has failed, a teammate's merge caused a conflict, and two review comments await a reply. He wants help with these chores, but not from anything that signs off on his work or merges it.

PR Steward matches that description. It is an agent in Anthropic's Claude Ship, released in beta on November 23, 2026, and it works to keep a pull request green, meaning its checks pass. It jumps in on failing CI (continuous integration) checks, on merge conflicts, and on review feedback. That feedback can come from Claude Ship's Code Review, from other review tools, or from team members.

Its role has a boundary: PR Steward is designed not to approve or merge pull requests. An admin turns it on for each repository.